To read through the code that Claude ran in a Claude Science chat, one step at a time and with results and figures alongside, look for the book icon at the top of the chat once code has been run. Editing and running code aren't possible in this view, although a Jupyter notebook download is offered. The icon's label is **Notebook**.